Engineers who would rather not begin with a terminal install command can reach Claude Code through a desktop application. After their organization grants access, they download the app and sign in using their company account. The coding agent is already included in the application. That app is Claude Desktop, and the place to open once signed in is its Code tab.